**Q: A colleague told me that science lessons made with the `k12-lesson-plan-creation` skill have you sort exit tickets into three piles. Is that right?**

Yes. The skill's science guidance, in Anthropic's GitHub repository anthropics/k12-teacher-skills, specifies three sort buckets for responses to the exit ticket, the single item that ends the lesson. Their names are "Got it", "Almost there" and "Needs re-teaching". After collecting the tickets, the teacher places each student's response in one of those three groups. The criteria for sorting appear in the lesson plan as a `cards` block, positioned after the exit ticket has been pulled in.